**`downloads.claude.ai` and Claude Desktop SSH remote sessions**

`downloads.claude.ai` is the address that the Claude Code engine is downloaded from for Claude Desktop SSH remote sessions. Whether to allow it depends on the installer that devices use:

* **Regular installer**: devices must reach the address. The host fetches the engine from it when it can. If it can't, the device downloads the engine and uploads it to the host.
* **Offline installer**: devices can do without the address for Linux x64 and arm64 hosts. For other hosts, they still need it.